**We upgraded a Claude project, and my script still has its classic ID. Tags I set should carry over, right?**

They don't. When you call Update Project Tags in the Claude Admin API (`POST /v1/organizations/apps/projects/{claude_project_id}/tags`) with an upgraded project's classic ID, the tag is stored on the classic project and stays there. It doesn't reach the upgraded project.

So if the upgraded project isn't showing a tag you set, check which ID your script placed in `claude_project_id`. Stored IDs from before the upgrade are the ones to review. The project tags API is in beta for eligible Claude Enterprise organizations.